**Using Bedrock in another AWS account without sharing keys**

A Claude apps gateway in one AWS account can serve Amazon Bedrock models from a second account with no long-lived access key passing between them. Its own identity does nothing for that upstream except call `sts:AssumeRole`, and the temporary credentials it receives, valid for one hour, sign each Bedrock request. Two conditions stop the gateway at startup: a Claude Code version before v2.1.281, and an upstream that authenticates with `aws_bearer_token`, since SigV4 source credentials are needed. The upstream setting in `gateway.yaml` that enables this is `assume_role`.